A Go service sends the model ID `claude-sonnet-5-6` in `Model`, but the team created its Claude Sonnet 5.6 deployment in Microsoft Foundry under a custom name. Foundry expects the deployment name in that field (`model` outside the Go and C# SDKs). Correcting the value, then confirming in the Foundry portal that the deployment is present and properly configured, is the fix for the error `Invalid model parameter`.